**`role_ids`: the starting point of a Claude Enterprise group audit**

`role_ids` is one of three fields to record, with `id` and `name`, when you list groups at the start of a group membership audit in a Claude Enterprise (claude.ai) organization. It tells you which groups carry sensitive roles. For each of those groups, page through the Admin API's members endpoint and compare the member emails with your identity provider's roster:

```
GET /v1/organizations/rbac_groups/{rbac_group_id}/members
```

Group `GET` endpoints need an Enterprise Admin API key with the `read:rbac_groups` scope. A key with the read-only `read:org_audit` scope can call them too.